A name or a URL, but never both, tells a self-hosted Claude Managed Agents server on the `foundry` provider how to find its Foundry resource. A URL ending in `/anthropic` fits the case where the resource sits at another address, a proxy for instance, and it belongs in `inference.foundry.base_url` (`CMA_INFERENCE__FOUNDRY__BASE_URL`). A name is enough when calls should go to the default `https://<resource>.services.ai.azure.com/anthropic`, and it belongs in `inference.foundry.resource` (`CMA_INFERENCE__FOUNDRY__RESOURCE`).